The web fetch tool and the web search tool on Claude Platform are server tools, meaning the API runs them for you and there is no browser to operate. They are lighter than the browser use tool, which needs a browser run by your application. Reach for them when the job is reading pages you can point Claude to or finding sources on the web.